Claude 2 is an Anthropic model that became available to customers on Amazon Bedrock, according to an announcement Anthropic published on August 23, 2023. Amazon Bedrock is a fully managed service that provides foundation models through an API. The announcement, titled "Claude 2 on Amazon Bedrock," gave three examples of teams building with the newly available model: LexisNexis Legal & Professional, Lonely Planet and Ricoh USA.